**The retired job that doesn't show up**

Daniel, who maintains internal tools for a property management company, wants to copy the settings of an agent job his team retired last quarter. He lists the company's jobs through the Claude API, but the old one is missing, and he wonders whether it was lost.

Its absence is the default behavior. The Managed Agents beta endpoint `GET /v1/deployments` leaves archived deployments out. The boolean query parameter `include_archived` defaults to false, and setting it to true adds them to the list:

```bash
curl "https://api.anthropic.com/v1/deployments?include_archived=true" \
    -H 'anthropic-version: 2026-10-21' \
    -H 'anthropic-beta: managed-agents-2026-04-01' \
    -H "Authorization: Bearer $ANTHROPIC_API_KEY"
```

One restriction applies: `include_archived` cannot be combined with the `status` filter, which selects `active` or `paused` deployments. Daniel removes `status` from his saved request before adding the new parameter.